**`availableReportTypes` and `organizationBalance` in TRES Finance exports**

`availableReportTypes` is the GraphQL query that the tres-cost-basis skill, in the TRES Finance plugin for Claude Code, uses to list available exports, with the fields `name`, `exportType`, `entitiesType` and `llmDescription`. `organizationBalance` is the query that then triggers an export. It accepts `exportName`, `exportFormat`, `currency` and `outputFormat`, where `"XLSX"` is one example of an output format.

```graphql
query AvailableReports {
  availableReportTypes {
    name
    exportType
    entitiesType
    llmDescription
  }
}
```

```json
{
  "exportName": "Cost Basis Stack Per Asset - April 2024",
  "exportFormat": "COST_BASIS_STACK_PER_ASSET",
  "currency": "usd",
  "outputFormat": "XLSX"
}
```